**When Claude Code asks a multiple-choice question, and which models got a new default prompt**

Decisions that Claude genuinely cannot make itself were, according to the Claude Code 2.1.154 changelog, the cases for which it now kept the multiple-choice question prompt. It no longer asked when the context it already had was enough to go ahead. Haiku, Sonnet, and Opus 4.7 and earlier were the exceptions to another change in that release: every other model now defaulted to the lean system prompt.